**Q: If I remember correctly, the claude-for-legal M&A schema treats assignment as its own column, apart from change of control, and has a value for contracts that can go to affiliates. Correct?**

Correct on both points. In the "M&A Diligence — Standard" schema of the corporate-legal plugin's tabular-review skill, `assignment` is distinct from `change_of_control`. It asks whether the target company can assign the agreement and what restrictions apply, and assignable_to_affiliates is one of its six options:

```yaml
- id: assignment
  label: "Assignment"
  type: classify
  options: [silent, consent_required, consent_not_unreasonably_withheld, freely_assignable, assignable_to_affiliates, non_assignable]
  prompt: "Can the target assign this agreement? What restrictions apply?"
```

Three of the values (silent, consent_required and consent_not_unreasonably_withheld) also appear in `change_of_control`. The values freely_assignable, assignable_to_affiliates and non_assignable belong to `assignment`.